A sixth-grade math teacher has just finished three days on ratios and cannot tell whether to move on or reteach. She wants a quick way to see how her students are actually reasoning.

The Check for understanding skill in Claude for Teachers is built for this decision. It builds short, standards-aligned checks for understanding that surface what students are thinking, so that the teacher knows what to teach next. Subject matters here: the skill was available for math at launch, which fits her class. Anthropic announced Check for understanding on August 28, 2026 as one of two new back-to-school teaching skills co-developed with Learning Commons, alongside Lesson preparation.